Before picking a model, check your organization's retention arrangement. If it is legacy zero data retention (Legacy ZDR), two models are unavailable under it unless Anthropic has given express authorization, since they require data to be retained for 30 days. Those two are Claude Fable 5.2 and Claude Mythos 5.2, each of which is classed among the Covered Models.